**Nobody will be around at 3 a.m. to approve tool calls, and I'm nervous about an agent looping and burning money. How does the Cookbook reviewer handle both?**

The Claude Cookbook recipe "Build a scheduled repository reviewer" uses three Claude Agent SDK (Python) options. For approvals, it sets `permission_mode="dontAsk"`, a mode that never prompts and denies anything not pre-approved, so the read-only agent can run unattended. For limits, it sets `max_turns` and `max_budget_usd`, which bound the run's turns and spending to values suited to a scheduler. The agent is also restricted to the `Read`, `Glob` and `Grep` tools, leaving it no write tool.